**Q: I'm not using Node. What is the actual algorithm for checking that a Zoom Team Chat webhook really came from Zoom?**

A: The Team Chat webhook guide in the Zoom plugin (a partner-built Claude plugin in anthropics/knowledge-work-plugins) lays it out as a sequence of steps. Extract `x-zm-signature` and `x-zm-request-timestamp` from the request headers. Build the message `v0:{timestamp}:{JSON body}`, using the timestamp header and the JSON request body. Compute the HMAC-SHA256 of that message with your secret token as the key, encoded as a hex digest. Then compare it with the header: the value of `x-zm-signature` must equal `v0=` followed by your digest. Accept the request if the two match, and reject it if they do not.